**Q: I wanted to match the prose of a Clinical Trial Forecast report to the simulation, but the narrative has no Greek letters or parameter names. Where did they go?**

They are in the appendix and the parameter table. The style guide of Anthropic's Clinical Trial Forecast skill bars parameter ids, Greek symbols, mixture or component labels, scenario codes and any other name the model invented from the Summary and the narrative prose. Its reason is that a reader outside the project cannot follow them. In prose, Claude names every quantity by what it is and explains every scenario in a clause. Ids and symbols belong only in the appendix and the parameter table, where each is introduced once with its plain name.